**How to prepare a fund's month-end close for review with Claude**

These steps follow the workflow that Anthropic describes in its guide "The AI investment firm". Claude prepares the close, and the finance team reviews it.

1. **Save the checklist as a skill.** The finance team's own month-end checklist becomes the skill that Claude works through.

2. **Supply the data.** Claude uses two sets of inputs. The first is the firm's books or shadow books, and the second is the extracts from the fund administrator.

3. **Consider Anthropic's finance plugin.** The guide names this plugin as a starting point for three tasks: journal entries, reconciliations, and variance analysis.

4. **Have Claude work through the checklist.** It prepares the following items:
   - accruals
   - roll-forwards
   - allocations
   - draft journal entries
   - variance commentary
   - the close report

5. **Review the results.** Each of these items goes to the finance team, and the journal entries arrive as drafts.

A related check belongs to a separate use case in the same guide, the one on checking the administrator's net asset value (NAV). There, Claude ties every capital-account statement to the NAV pack and flags any mismatches it finds. The guide places this check before distribution, and it covers all of the statements.